Reviewing the hosts that a Claude Managed Agents environment allows is the right step for one particular failure in a `limited` sandbox: a 403 that names a blocked host. Other 403 responses, such as `Access restricted by network policy. Contact IT Administrator.`, are Claude API sandbox-restriction errors and call for moving the request out of the sandbox. Reading the message tells the two kinds apart. Managed Agents is in beta and uses the header `managed-agents-2026-04-01`.